**Separating the answer from the thinking in TypeScript**

*Beginner here. With adaptive thinking on Claude Opus 5.6, TypeScript complains about `response.content[0].text`. How do I send the request and pull out each part?*

In the Claude API TypeScript SDK, `response.content` is an array of blocks of different types, so check `block.type` before reading a field. Use `block.thinking` for `"thinking"` blocks and `block.text` for `"text"` blocks:

```typescript
const response = await client.messages.create({
  model: "claude-opus-5-6",
  max_tokens: 16000,
  thinking: { type: "adaptive", display: "summarized" },
  output_config: { effort: "high" },
  messages: [{ role: "user", content: "What is 318 * 64?" }],
});

for (const block of response.content) {
  if (block.type === "thinking") {
    console.log("Thinking:", block.thinking);
  } else if (block.type === "text") {
    console.log("Response:", block.text);
  }
}
```

Keep `display: "summarized"`, because thinking text is empty by default on Claude Opus 5.6. Setting effort to `high` raises it from this model's `medium` default.